In production, a Claude ticket router needs only the ticket and gives back a summary and an intent. Under test, it also has to receive the right answer and report whether it matched and how many tokens the call used. Anthropic's Python example covers this by changing both ends of the function. One more input, supplied by the test cases, is named `actual_intent`, and the return value grows from `summary, intent` to four items:

```python
def classify_support_request(ticket_contents, actual_intent):
    ...
    return summary, intent, correct, usage
```